A reliability plan for a Claude API application might cite 99.5 percent uptime. Two limits come with that figure: Anthropic describes it as a target, and it applies to traffic that fits within the input and output tokens per minute an organization has committed to. Anything beyond that amount drops to the standard tier. The tier that pursues this goal, by assigning prioritized computational resources to requests, is Priority Tier, a legacy offering whose commitments can no longer be purchased.